"Automate repeat work" is the third teaching section in "Claude Code in action", the Claude Academy course on Claude Code. Two lessons make it up. The first is "Scheduled tasks and headless", and the second is "GitHub Actions and Code Review". The section comes after "Configure Claude" and before "Verify and share".